Some Claude Code behaviors switch off as soon as a single `false` appears, whether in an admin source of any rank (remote settings, an MDM policy, a managed settings file) or, for one machine, in the developer's user or local settings. The keys that work this way can only deny: `syncClaudeAiPlugins`, `syncClaudeAiSkills` and `useAutoModeDuringPlan`. For the last of these, Claude Code v2.1.314 and later disregard a `false` when it sits in a user or local file that was excluded with `--setting-sources` or a similar option.